**Glossary: terms used to describe current Claude API models**

**Friendly name.** The human-readable label of a model, for example "Claude Opus 5.5". It suits slides and menus, but it is not the model ID.

**Alias.** The lowercase, hyphenated ID to send to the Claude API. For Claude Opus 5.5 it is `claude-opus-5-5`. Copy aliases exactly as Anthropic lists them, because an ID that was guessed or pieced together from a pattern causes an API error.

**Full ID.** A second exact ID that ends in a date. Among current models only Claude Haiku 4.5 has one, `claude-haiku-4-5-20251001`, alongside its alias `claude-haiku-4-5`. Both are listed, and the alias is the one to use. All other current Claude models appear under an alias and nothing else.

**Context window.** The number of tokens a model can take in. Claude Fable 5.2, called with `claude-fable-5-2`, has a 1M window.

**Max output.** The most tokens a model can generate in one response. It is 128K for every current model except `claude-haiku-4-5`, which stops at 64K. A request needing more than 64K and up to 128K output tokens can therefore go to any current model but that one, subject to the access condition on the Mythos family below.

**Active.** The status that all current models carry. Claude Fable 5.2 is Active with no added condition in its status.

**Verified organizations only.** A condition attached to the status of the three Claude Mythos models. They allow 128K output like the rest, but only verified organizations can use them. Claude Mythos 5.2 (`claude-mythos-5-2`) illustrates this: it has the same 1M context and 128K max output as Claude Fable 5.2, and verification is required to call it.